**Creating and listing vaults with the Claude API**

To make a new vault through the Claude API, a developer sends `POST /v1/vaults`. To get a listing of vaults, the developer calls that same path with a different method, `GET /v1/vaults`. The reference for the Vaults API, which is in beta, names the first of these operations Create a Vault and the second List Vaults.